An engineering manager opens a self-evaluation and finds a single vague line about being good at reviewing code. She wishes something had pressed the author for evidence before it reached her.

Jamf built a self-evaluation skill, a guided conversational workflow, in Claude Cowork that does this pressing. As Jamf software engineer Nick Benyo described it to Anthropic, the skill works through each competency in turn: it asks about a specific behavior, listens to the answer, then pushes for a concrete example. In the old spreadsheet process, someone might write "I do thorough code reviews" and call it done. The skill follows up by asking what review, what feedback the engineer gave and what changed because of it. If the engineer gets stuck, the skill can pull up their recently closed Jira tickets to jog their memory.